Writing four thin wrappers for a documentation linter's agent notes, a Python developer copies the add function three times and changes only the method name. Every wrapper now passes the store's ID first, which is right for just one of them.

The Python SDK's methods for Claude Managed Agents memory stores (beta) don't share one argument order. `create()` takes the memory store ID in first position. `retrieve()`, `update()` and `delete()` act on an existing memory, so the memory ID leads and the store follows as the keyword `memory_store_id`:

```python
memories = client.beta.memory_stores.memories

mem = memories.create(
    store.id,
    path="/preferences/formatting.md",
    content="Always use tabs, not spaces.",
)
memories.retrieve(mem.id, memory_store_id=store.id)
memories.update(mem.id, memory_store_id=store.id, content="Use spaces.")
memories.delete(mem.id, memory_store_id=store.id)
```

Here `store` is the memory store, and `mem` is the memory that `create()` returned.